Three kinds of event can open a session created from a deployment in the Anthropic Terraform provider. System content to append goes in `system_message`, a task specification with a grading rubric goes in `user_define_outcome`, and content blocks from the user go in `user_message`. All three are optional attributes of the entries in `initial_events`, the list that `anthropic_beta_deployment` sends to each new session.

```terraform
initial_events = [
  { user_define_outcome = { description = "A report.md of yesterday's orders." } },
]
```